Catalog lead times may need padding when a warehouse sits far from the distribution centers that suppliers ship from. In the simulated data of Anthropic's StockPilot workshop, the case is WH-WEST in Reno, which gets +2 days because most suppliers ship from the east coast. The adjustment is only a rule of thumb, and a note about a specific supplier takes precedence over it. This per-warehouse guidance belongs to the `supplier-selection` skill.